`"end_turn"` is a value that `stop_reason.type` can take on a refused turn in Claude Managed Agents. The field belongs to the `session.status_idle` event, which arrives when a safety classifier has stopped a turn and the session goes idle. Because the value isn't guaranteed to be `"refusal"`, a handler that reads only `stop_reason.type` can miss the refusal. It has to compare `stop_details.type` with `"refusal"` as well. Streaming refusals in Managed Agents are in beta, covering all models on the Claude API and Claude Platform on AWS.